A buyer who approves a set of supplier emails in Claude for Manufacturing has approved exactly those drafts and exactly those addressees. If another supplier joins the list later, or a chase is written later, the earlier yes does not stretch to it. The buyer also does the sending, from their own mailbox, whether the message is a package cover, a chase, a restatement request, an award note or a regret note. The plugin's `approval-gates.md` file calls this rule the send gate and applies it to the `supplier-quote-request` skill.